# Decision Guide: Full Plugin or Individual S&P Global Skills?

The S&P Global Plugin in Anthropic's `anthropics/financial-services` repository can be installed whole, or its skills, which are plain markdown files, can be loaded separately. The route depends on where you work.

**You want the full plugin.** Use Claude Cowork. This route requires a paid Claude plan (Pro, Max, Team or Enterprise) and Claude Desktop for macOS or Windows. From the Cowork tab, click Customize with Plugins, choose Personal in Browse Plugins, click the plus sign "+", and authenticate with S&P Global credentials when prompted.

**You want one or several skills in Claude Desktop.** The full plugin is unnecessary. Open Settings, go to Capabilities → Skills, click Add, and upload the skill files from the repository. They are available in Claude Desktop sessions immediately after upload.

**You work in Claude Code.** For individual skills there, the plugin's README refers users to the Claude Code documentation.

**You work in ChatGPT.** The README offers three options. Skill content pasted into Custom Instructions (Settings → Customize ChatGPT) applies globally across sessions. A knowledge file uploaded within a Project scopes the context to a specific workflow. The content can also be added to a Custom GPT's configuration.

**You work on some other AI platform.** Check what the platform supports. If it has a system prompt or persistent instruction layer, paste the skill markdown there. If it supports file-based knowledge retrieval, upload the skill file. No special formatting or tooling is required, and the principle is the same everywhere: load the skill content so that the model has it as persistent context.